**Q: I've always forced a tool call to get predictable output from Claude. We're standardizing on Opus 5.5, which won't take that. What do I use instead?**

Claude Opus 5.5 rejects forced `tool_choice` (`{"type": "tool"}` or `{"type": "any"}`) with a 400 error, as do Claude Sonnet 5.5 and Claude Fable 5.1. On these three models the Claude API gives you three alternatives:

1. Send `tool_choice: {"type": "auto"}`, which lets Claude decide whether to call a tool, and include an explicit instruction that names the tool you want used.
2. Add `"strict": true` to the tool definition.
3. Use structured outputs, configured through `output_config.format`.

Forced `tool_choice` is still accepted on Claude Haiku 5.5 (`claude-haiku-5-5`), so requests sent to that model can keep it.